Ideas for cutting Claude API spend can look sound on paper and still hurt results once an agent runs. In Anthropic's August 9, 2026 cost-optimization cookbook, moving a manual behind a tool lowered cost but lost a claim in each run, and tool search raised cost while scoring 8/10 and then 9/10. Effects like these show up only through measurement, and scores varied between runs of the same configuration. For that reason the guide, "Cost Optimization on the Claude API," tested every lever in two trials on its 10-claim eval and recommends running multiple trials.